Code in a Claude Managed Agents (beta) sandbox that holds your own organization's API key or access token can call the Claude API outside the limits you set on the agent. That makes it unsafe to fix another organization's key by dropping in one from the organization that runs the session. Credentials from an organization on your trusted list escape the same limits, and calls made with them follow that organization's settings for data retention, encryption and region. The controls that don't apply in either case are the agent's tool settings, approvals and budget.